**Q: While reading the fallback helpers in the Anthropic C# SDK I noticed JSON being read by string key when typed properties exist. Should I flag that in review?**

Usually not. REVIEW.md in anthropics/anthropic-sdk-csharp says not to report `JsonObject` reads and edits of wire events in `src/Anthropic/Helpers/Fallbacks`, which keep fields the current version does not model. It also says not to report reading a field through `RawData`, `TryGetProperty` or another string key when two conditions hold. The generated property would throw `AnthropicInvalidDataException` on an absent, malformed or unknown value, and the read sits in code that must not throw, such as streaming, middleware or fallback code.